**Q: Our organization already has an external key config with Anthropic. Can I bring it under Terraform without creating a new one?**

Yes, the `anthropic_external_key` resource in the Anthropic Terraform provider supports import. This resource represents an organization-scoped CMEK external key config, and an existing one can be imported with the `terraform import` command:

```shell
terraform import anthropic_external_key.example_external_key '<external_key_id>'
```

Here `anthropic_external_key.example_external_key` is the resource address in your configuration, and `<external_key_id>` is a placeholder for the existing key's ID. The resource's `id` is a tagged ID prefixed `ekey_`, or, on Claude Platform on AWS, an AWS KMS key's ARN.